**Where does effort go in a Python request?**

*I assumed effort sits inside the `thinking` dict where the budget used to be. Upgrading from Claude Opus 4.6. Correct?*

Effort goes in a separate argument, `output_config`. In the Anthropic Python SDK, an extended-thinking call on `claude-opus-4-6` passed `thinking={"type": "enabled", "budget_tokens": 10000}` with `max_tokens=16000`. The adaptive-thinking replacement keeps that `max_tokens`, drops the budget, and moves to Claude Opus 5.6:

```python
client = anthropic.Anthropic()

client.messages.create(
    model="claude-opus-5-6",
    max_tokens=16000,
    thinking={"type": "adaptive"},
    output_config={"effort": "high"},
    messages=[{"role": "user", "content": "..."}],
)
```

Treat `high` as an example level and not as the equivalent of 10000 tokens. Choose yours by starting from Anthropic's recommended effort levels and comparing them on your own evaluations.